A demand letter going to a counterparty is an external deliverable and must not carry the `PRIVILEGED & CONFIDENTIAL — ATTORNEY WORK PRODUCT` header. The work-product header goes on the internal file that tracks the letter through pre-send items, send mechanics, after-send items and a materiality call. That file, saved under the demand's slug in the plugin's config directory, is the post-send checklist:

```
~/.claude/plugins/config/claude-for-legal/litigation-legal/demand-letters/[slug]/checklist.md
```

It is written by `/demand-draft` in the litigation-legal plugin of Anthropic's claude-for-legal repository.